**Design note: what lives on the agent and what lives on the session**

GitHub integration in Claude Managed Agents splits configuration across two objects. The agent definition declares the GitHub MCP server, and the session mounts the repository into its sandbox.

On the agent side, two entries passed to `client.beta.agents.create` in the Python SDK work as a pair:

```python
mcp_servers=[
    {
        "type": "url",
        "name": "github",
        "url": "https://api.githubcopilot.com/mcp/",
    },
],
tools=[
    {"type": "mcp_toolset", "mcp_server_name": "github"},
],
```

The server entry has a type, a name and a URL. No authentication token is stored in the agent definition. The `tools` list can also hold the `agent_toolset_20260401` toolset, with `configs` entries such as `{"name": "web_search", "enabled": False}` and `{"name": "web_fetch", "enabled": False}` to disable those tools.

On the session side, a `github_repository` resource in `resources` identifies the repository and may include the GitHub token used to clone and push.

Sessions hold state. Their transcripts persist until you delete them, and Managed Agents accordingly does not qualify for zero data retention (ZDR), apart from self-hosted Managed Agents under Legacy ZDR.

Availability should also be recorded in any design. The capability is a beta, identified by the header `managed-agents-2026-04-01`. It is offered at beta level on Claude Platform on AWS, on Claude Models on Google Cloud (Anthropic managed), and on the Claude API itself.